**Adding a telemetry destination without writing code**

*Our observability lead doesn't script. Can she tell Claude Platform where to send OpenTelemetry traces herself, or does a developer have to make an API call?*

She can do it herself. For OpenTelemetry API tracing, Claude Platform accepts a new telemetry destination by either of two routes: the Console or the Admin API. The Console suits someone who prefers not to write requests, while the Admin API suits a team that automates its setup. Let her know that choosing workspaces is also part of setting up API tracing, so she should agree with your team beforehand on which ones to select.